A museum's online tour posts schedule notes into Zoom chat from a Windows app. Visitors keep missing the time, so the developer, Kwame, wants that one word to stand out from the rest of the sentence.

In the Zoom Windows Meeting SDK, `IChatMsgInfoBuilder`, the builder for outgoing chat messages, styles a range of the text. The chat example in the partner-built Zoom plugin in Anthropic's knowledge-work-plugins repository lists four basic styles: `SetBold(start, end)`, `SetItalic(start, end)`, `SetUnderline(start, end)` and `SetStrikethrough(start, end)`. Each takes only the two positions, which are 0-indexed character positions.

In the note below, "noon" occupies positions 14-17. Following the example's pattern of passing one past the last character as the end, Kwame writes:

```cpp
builder->SetContent(L"Doors open at noon");
builder->SetBold(14, 18);
```

Calling `SetUnderline(14, 18)` instead would underline the same word.